`ArchiveEnvironment` and `ProcessEnvironmentWork` are two AWS IAM actions on Claude Platform on AWS that wildcard denies can miss. A deny on `aws-external-anthropic:Delete*` leaves `ArchiveEnvironment` unblocked. `ProcessEnvironmentWork`, which self-hosted sandbox workers use on work items, matches none of `Create*`, `Update*`, `Delete*`, or `Archive*`. A policy meant to block every write route under `/v1/environments` has to deny these five actions:

```text
aws-external-anthropic:CreateEnvironment
aws-external-anthropic:UpdateEnvironment
aws-external-anthropic:ArchiveEnvironment
aws-external-anthropic:DeleteEnvironment
aws-external-anthropic:ProcessEnvironmentWork
```